**Resending a refused Google Cloud request in another form**

A batch call or a gRPC call that Claude sends with a Google Cloud identity may be refused in Claude Tag even though it leaves credentials and access untouched. Asking Claude to split the batch into separate calls, or to use REST in place of gRPC, can put it in an allowed form. This approach is meant only for needed requests that neither create nor read credentials nor alter who has access. The setting doing the refusing is **Block requests that mint new credentials**.